**I got an audit-xls report back on my model with a few rows marked Critical. I'm assuming those mean the numbers are actually wrong, not just sloppy. Is that right?**

Yes. In the audit-xls skill from the earnings-reviewer plugin of Anthropic's anthropics/financial-services repository, Critical is the grade for wrong output. The examples the skill gives are a balance sheet that doesn't balance, a broken formula, and cash that doesn't tie, meaning that ending cash on the cash flow statement differs from cash on the balance sheet. Issues that are risky but haven't been graded as wrong output, such as hardcodes, go under Warning, and style matters go under Info.